After a merger, a brewery's ordering app and a distributor's route planner run in separate Anthropic organizations that share a parent organization. The brewery attached its own encryption key long ago, and the merged engineering team assumes that both sides now get records when Anthropic staff view their content.

Those records come from Access Transparency, and the assumption has two gaps.

First, attaching a customer-managed encryption key (CMEK) can turn on Access Transparency, but it doesn't do so for other organizations under the same parent organization. The brewery's key did nothing for the distributor.

Second, the brewery's own status is uncertain. When an organization already has a key attached, Access Transparency might not be on. The way to check is to contact the organization's Anthropic account representative.